# Caching slow commands in a Claude Code status line

The status line in Claude Code is a bar at the bottom of the interface that shows whatever a configured shell script prints. Claude Code passes session data to the script as JSON on stdin, and during an active session it runs the script frequently. A command that is slow once is therefore slow many times over. Git commands such as `git status` and `git diff` are the usual culprits, especially in large repositories.

The remedy is to save expensive results in a temp file and refresh that file only periodically. Claude Code's git caching example sets `CACHE_MAX_AGE` to 5 seconds. On each run the script first asks whether the cache file is missing or more than 5 seconds old. If it is, the script runs git and rewrites the file. If it is not, the script skips git and displays the values already stored.

A refresh uses four commands:

| Command | Purpose |
|---|---|
| `git rev-parse --git-dir` | Checks that the directory is a git repository |
| `git branch --show-current` | Gives the branch name |
| `git diff --cached --numstat` | Its line count is the number of staged files |
| `git diff --numstat` | Its line count is the number of modified files |

The name of the cache file has two requirements. It must stay the same from one invocation to the next within a session, or the script never finds what it saved. It must also differ between sessions, so that two sessions running at once in different repositories don't display each other's git state. The `session_id` field in the JSON input satisfies both, because it is unique per session and stable for the session's lifetime.